# Worked example: a computer use agent that upgrades on Amazon Bedrock, then leaves it

A Python agent drives a desktop with the `computer_20251124` computer use tool on Claude Fable 5.1 through Amazon Bedrock. The team plans two moves: first to Claude Fable 5.2 on Bedrock, later to the Claude API.

The motive for the first move is price. Claude Fable 5.2 costs $8 USD per million input tokens and $40 USD per million output tokens, where Claude Fable 5.1 costs $10 USD and $50 USD. The API surface, always-on adaptive thinking, forced tool choice restriction and data retention requirement carry over. Four changes can break code: the prefix check, thinking block compatibility, the computer use tool and advisor pairing. This example follows the computer use tool.

**Move 1: Amazon Bedrock.** The agent sends an inference profile ID to `bedrock-runtime`, the one endpoint that serves the model:

```python
model = "global.anthropic.claude-fable-5-2"
```

The tool definition can stay. Amazon Bedrock is the only platform where Claude Fable 5.2 accepts `computer_20251124`, and Claude Mythos 5.2 accepts it there as well. With the InvokeModel API, the request body carries the beta value:

```json
"anthropic_beta": ["computer-use-2025-11-24"]
```

**Move 2: the Claude API.** The model ID becomes the one used on every platform other than Bedrock:

```python
model = "claude-fable-5-2"
```

Here a `tools` entry of type `computer_20251124` returns a 400 error. The team makes four edits:

1. Declare the `computer_toolset_20260801` toolset in place of the earlier tool.
2. Stop sending the computer use beta header.
3. Leave `name` and the display dimensions out of the entry.
4. Update the agent loop for the toolset.